**I've wired up plenty of plugins before. Before I add IBISWorld to Claude, what tools does it actually expose, and how many?**

The IBISWorld plugin's page in the Claude marketplace lists eight tools. Two names start with `fetch_` and six start with `search_`:

- `fetch_metadata`
- `fetch_chapters`
- `search_company`
- `search_industry`
- `search_industry_region`
- `search_procurement`
- `search_business_environment`
- `search_segment_benchmark`

Note that `search_industry` and `search_industry_region` are separate tools with similar names. These eight tools belong to the plugin that IBISWorld's listing describes as offering financials, risk data and analysis on 50,000 industries.